# Briefing: scopes for Zoom account settings

**Subject.** The granular OAuth scopes that the partner-built Zoom plugin's reference file, granular-scopes.md, lists for reading and changing a Zoom account's configuration. The file is part of the plugin's oauth skill in Anthropic's knowledge-work-plugins repository. Each scope is a colon-separated string, and the ones below end in `:admin` or `:master`.

**General settings.** Both directions offer both suffixes. Getting account settings uses `account:read:settings:admin` or `account:read:settings:master`. Updating them uses `account:update:settings:admin` or `account:update:settings:master`.

**Locked settings.** Reading and updating are not symmetrical here. The update endpoint lists `account:update:lock_settings:master` and `account:update:lock_settings:admin`, but the endpoint that gets locked settings lists `account:read:lock_settings:master` alone.

**Virtual backgrounds.** For uploading the account's virtual background files, the reference gives `account:write:virtual_background_files:master` and `account:write:virtual_background_files:admin`. For deleting them, it gives `account:delete:virtual_background_files:master` and `account:delete:virtual_background_files:admin`.

**Webinar registration, domains and options.** Five endpoints have no `:admin` form in the reference:

- Getting webinar registration settings takes `account:read:registration_settings:master`.
- Updating webinar registration settings takes `account:update:registration_settings:master`.
- Getting managed domains takes `account:read:managed_domains:master`.
- Getting trusted domains takes `account:read:trusted_domains:master`.
- Updating options takes `account:update:options:master`.

**Point to watch.** An app that requests only `:admin` scopes finds listed scopes for reading and updating general settings, updating locked settings, and uploading or deleting virtual backgrounds. It finds none for reading locked settings or for the five endpoints in the list above.